`before_id` is an optional query parameter of the Claude API's beta `GET /v1/organizations/webhooks` call, and it takes a webhook endpoint ID as a cursor. The result is the first `limit` endpoints that come before the cursor in list order, where `limit` is the page size. It is not the `limit` endpoints just before the cursor. With `before_id`, `has_more` counts only endpoints before the cursor. The beta header is required, and `$ENDPOINT_ID` below holds the cursor.

```bash
curl "https://api.anthropic.com/v1/organizations/webhooks?before_id=$ENDPOINT_ID&limit=10" \
    -H 'anthropic-beta: webhooks-2026-10-07' \
    -H "Authorization: Bearer $ANTHROPIC_API_KEY"
```